**I'm new to this. When Claude uses Anthropic's xlsx skill, the first step must be installing openpyxl and pandas with pip. Is that correct?**

It isn't. The xlsx skill, published in Anthropic's anthropics/skills GitHub repository, states that `openpyxl`, `pandas` and `markitdown` are preinstalled. Its instruction to Claude reads: "do not run `pip install` first; write the script and import directly." Installation is only a fallback, allowed in two situations. One is that an import fails, and the other is that the `markitdown` command is missing. In either case the skill tells Claude to `pip install` the missing package.